**Contents of an Agent Proxy check**

Checks, the request descriptions that Claude Code's self-hosted Agent Proxy sends to Anthropic before forwarding, carry details such as method, host, and path. By default they also carry query string and header values. Those include cookies and API keys placed in headers other than `Authorization`; the value of `Authorization` is omitted. Today, neither request bodies nor response bodies are part of a check.